Aiko, a developer moving a parking-permit system to new code, has just finished going through the business rules with a city clerk. Two answers differ from what was recorded last week, and she does not know what to run now.

After `modernize-review`, the code-modernization plugin for Claude Code names the next command:

```
/code-modernization:modernize-brief $system
```

`$system` is the name of the system. If the brief already exists and any rule changed, the command should be run again. That matches Aiko's situation if her team wrote a brief earlier, because two rules changed. There is one alternative: when the plan is already approved, the next step is the brief's next build command. The review command tells Claude to give the person this next command at the end.